Before forwarding a recorded talk to his product managers, Tomasz, who leads a design team, wants to know who is speaking and whether they build products themselves. The webinar "Building Products on Claude Opus 4.6 — A Customer Success Story with Shortcut and Hex" has three featured speakers. Nico Christie is Co-Founder and Chief Product Officer at Shortcut. Olivia Koshy is Product Lead at Hex. Carly Ryan comes from Anthropic's Applied AI team. So two of the three are product builders at customer companies, and the third works at Anthropic. Anthropic describes Christie and Koshy as builders who have gone deep on Claude Opus 4.6 in production, and says all three work with the model every day.